**Passing the MCP Inspector's file-store passphrase directly**

When the passphrase for the MCP Inspector's encrypted file secret store is supplied as an environment value rather than through a file, it goes in `MCP_INSPECTOR_SECRET_KEY`. The value should be generated and high in entropy. Only one source of the passphrase is allowed at a time: the Inspector treats it as an error if this variable is non-blank while `MCP_INSPECTOR_SECRET_KEY_FILE`, the preferred file-path variant, is also set.